**Get Invite and Delete Invite (Claude API)**

Get Invite retrieves an organization invite by its ID, and Delete Invite deletes a pending invite. Both are Organization endpoints of the Claude API, and both identify the invite through the `invite_id` path parameter. Only the HTTP method separates them:

```
GET    /v1/organizations/invites/{invite_id}
DELETE /v1/organizations/invites/{invite_id}
```